The pptx skill in Anthropic's anthropics/skills GitHub repository is a set of instructions that Claude loads for work on PowerPoint files. Its first rule for deck content is "One message per slide," so that a deck advances theme by theme and message by message. The skill names the pyramid as a common way to order those messages: the main message comes up front, an executive summary previews the deck's sections, the sections follow, and a conclusion closes the deck, usually with next steps that act on the findings.